**Glossary for the TELUS and Claude case**

TELUS is a communications technology company headquartered in Canada. The following terms recur in Anthropic's customer story about its use of Claude.

**Fuel iX.** A proprietary generative AI platform that TELUS built when generative AI first reached the market, instead of simply taking up publicly available tools. It began as an internal platform, and after its success there TELUS offered it to customers. Through Fuel iX, businesses of all sizes get access to models like Claude, which forms part of TELUS's push for nationwide AI adoption in Canada.

**Choice-first.** The design philosophy of Fuel iX. Team members work in a secure and flexible environment and can select among AI models for different tasks, including Claude models developed by Anthropic.

**Custom AI solutions.** Tools that team members in every department create through Fuel iX for their own needs, such as access to HR policies, real-time translation, brand guidelines and conversation coaches. They form one of two dimensions of TELUS's Claude implementation. In the other, developers use Claude for software development through tools like GitHub Copilot, Cline and Claude Code.

**Model Context Protocol (MCP).** The technology that lets Claude connect TELUS business systems that were previously incompatible, eliminating the complex integration work that would have ruled out team-built solutions. TELUS Distinguished Engineer Justin Watts described it as "the most transformative technology to impact TELUS in decades."

**HAIP Reporting Framework.** The reporting framework of the Hiroshima AI Process. According to the story, TELUS and Anthropic were each among the world's first to submit to it, sharing best practices for safe and trustworthy AI development in alignment with the G7 AI Code of Conduct.